**Q: My script checks for 201 Created after adding a federation rule. That's the success code, right?**

Change it to 200. A successful `POST /v1/organizations/federation_rules` call on the Claude API returns HTTP 200, and the body is the federation rule object. Its `type` is `"federation_rule"` and its `id` is a tagged ID. This excerpt shows those two fields and the name:

```json
{
  "id": "fdrl_01SDCCSbTxrXDpWc1phhtcfK",
  "name": "prod-deploy-pipeline",
  "type": "federation_rule"
}
```

The full object also carries the rule's `match` conditions, `target`, `oauth_scope`, workspace settings and timestamps. To enable the rule in more workspaces later, use the `/federation_rules/{federation_rule_id}/workspaces` sub-resource for that rule.